Docs, Slides, and Design are three of Claude's artifact templates, which are starting points for work you will share with others. All three are available on every Claude plan: Free, Pro, Max, Ultra, Team, and Enterprise. They are on by default, with one exception in timing. On Enterprise plans they turn on by default on October 15, 2026, and an Enterprise owner can turn them on before that date.